Connected folders in Cowork on macOS and Linux changed in Claude Desktop v6.28899.6, released 2026-11-20. They began to stay closed for as long as the app can't open a folder that it has to check. During that time, tasks with a connected folder don't start where file tools run on the user's own computer, as they do in third-party deployments. The error that appears names the folder to fix.